Every Monday, a property management firm wants a fresh summary of maintenance requests. The developer keeps a small server alive just to run a cron job that starts the agent and sends it the opening instruction.

Claude Managed Agents makes that server unnecessary through a deployment, which runs an agent on a schedule. Normally each session (one run of the agent) is created and then kicked off with `user.define_outcome` or `user.message`. For scheduled work, the per-session kickoff is skipped entirely.

The developer calls `deployments.create()` with two pieces: `schedule`, which says when the deployment fires, and `initial_events`, the events that the run starts from. Each firing creates the session autonomously, so none of the firm's code has to wake up on Monday to start the run. Once the deployment exists, the cron job can be removed.